**`memory_20250818` has no beta header requirement**

`memory_20250818`, the tool type for the Claude API memory tool that keeps Claude's files across conversations, works without a beta header. The beta label belongs to the SDK conveniences around it. Helper classes such as `BetaAbstractMemoryTool` (Python and C#) and the tool runner, which drives the tool-use loop for you, sit in the SDK's beta namespace. Their location in the SDK adds no header requirement to the tool itself.